Jonas builds usage reports for a research lab. To work out which requests belong to the same sitting at the keyboard, he wrote a script that opens each request body on the LLM gateway and compares the opening messages. It is slow and often guesses wrong.

Claude Code already labels its API requests with this information. The `x-claude-code-session-id` request header holds a unique identifier for the current Claude Code session. A gateway can use it to aggregate all requests from one session without parsing request bodies.

Jonas can drop the body comparison, log the header's value with each request, and group his report by that value. Requests with the same ID come from the same session. His gateway can use the header for this tracing without forwarding it to the upstream provider.